**Not now** is the right answer in Claude Desktop's renamed-folder prompt when the change is one you can't account for. The prompt, shown on macOS 14 or later, asks whether to keep a folder connected to a cloud session after a rename or move. Claude can itself rename and move folders inside the folders you connect. So if you didn't make the change, and you didn't ask Claude to make it, click **Not now**.